Cover letters appear on screen as Claude writes them in a PHP job-application helper. For this one streaming call the developer wants to give up when the first words are slow to come, and copied over the per-request `'transporter'` option that works for ordinary calls. It made no difference.

On `createStream()` in the Claude API PHP SDK, `'transporter'` is ignored when setting a per-request timeout. The option to use is `'streamingTransporter'`, and its Guzzle client needs `'stream' => true`. Pass this array as the call's `requestOptions:`:

```php
use GuzzleHttp\Client as GuzzleClient;

$requestOptions = [
    'streamingTransporter' => new GuzzleClient(['timeout' => 5.0, 'stream' => true]),
];
```

The five seconds limit only the wait for the response to start, so a long letter that is already streaming isn't cut off by them. A stall partway through needs `'read_timeout'` on the same Guzzle client.